Staff at a bookkeeping-automation company use Claude to draft their own reports, and the product sends small-business clients' requests to Claude as well. Everything runs in one Claude organization. Ahead of offering Anthropic's safeguards program to those clients, the lead developer proposes a tidy naming scheme with workspaces prefixed "internal" and "client" to keep the two apart.

That scheme doesn't meet the requirement. A company offering Enterprise Frontier Safeguards (EFS) to customers on Claude Platform keeps its customers' traffic in one organization and its own internal use of Claude in another. Separate workspaces inside a single organization aren't enough, however they are named.

The company needs two organizations. Its Organization Admin does the EFS setup steps in the one that carries client traffic. The EFS card's setup steps in the Verification Portal can create or link the internal organization, and that link can't be undone.